The most that a group can receive in pooled, plan-included Claude API credits in a month is $500 USD, which is the cap on Claude Team plans. Up to that ceiling, every Premium seat contributes $100 USD and every Standard seat contributes $20 USD to a single shared balance. An organization on a Nonprofit or Scientists discounted Team plan uses these rates as well.